Two definitions of a "ticket" live in an escape-room booking codebase written in TypeScript: the one that the app uses, and a hand-typed JSON description kept for Claude. They keep drifting apart.

JSON outputs, part of Claude's structured outputs, accept a structure described either as a JSON schema or as a type in the developer's own language. With a type, SDK helpers fill in `output_config.format` and parse Claude's response into that type, so the hand-written copy can go. In the TypeScript SDK, a Zod schema is wrapped in `zodOutputFormat()`:

```typescript
import { z } from "zod";
import { zodOutputFormat } from "@anthropic-ai/sdk/helpers/zod";

const TicketSchema = z.object({
  name: z.string(),
  room: z.string()
});

const client = new Anthropic();

const response = await client.messages.parse({
  model: "claude-opus-5-6",
  max_tokens: 1024,
  messages: [
    { role: "user", content: "Extract the booking: Priya wants the Pharaoh room." }
  ],
  output_config: { format: zodOutputFormat(TicketSchema) }
});

console.log(response.parsed_output);
```

Here `zodOutputFormat()` transforms the schema, while `parse()` validates the response and returns a typed result in `parsed_output`. The Python SDK does the equivalent with a Pydantic model.